**Code review: a cURL call that filters cost by project tag**

This shell command was submitted to query the cost endpoint of the Usage and Cost Analytics API on Claude Platform. It uses project tag reporting, a beta under the header `analytics-usage-cost-2026-08-24`. `COST_URL` holds the endpoint address, and headers are omitted.

```bash
curl "$COST_URL?tags.claude_project[Team]=R&D"
```

The author wants only usage whose project tag `team` has the value `R&D`.

**Wrong tag form.** Text that starts with `tags.` is a group-by value, as in `group_by[]=tags.claude_project[team]`. A filter opens with `tags[` and has the shape `tags[claude_project][team][]=`. Keep `claude_project` unchanged in either form.

**Missing `-g`.** Add this option so that cURL sends the brackets as written.

**Unencoded value.** Because this URL is handwritten, a value containing spaces or special characters such as `+` or `&` must be URL-encoded. Keys need encoding for `+` or `=`.

**Capitalization.** Sending `Team` is acceptable, since keys in a report request ignore case, but `r&d` would not match `R&D` because values are case-sensitive. Any code that reads the tag from a row must use the key's stored spelling, which is what rows show. An Enterprise Admin API key with the `read:project_tags` scope can list those spellings.

The corrected command:

```bash
curl -g "$COST_URL?tags[claude_project][team][]=R%26D"
```

**If the script moves to the SDK or the `ant` CLI.** Drop the manual encoding, because those tools handle it. The filter becomes the `tags` parameter (CLI `--tags`):

```json
{"claude_project": {"team": ["R&D"]}}
```

Grouping would use `group_by` (CLI `--group-by`) with `tags.claude_project[team]`, and a project filter would use `claude_project_ids` (CLI `--claude-project-id`).